**Q: Can I show a live counter while Claude is thinking? Using the Agent SDK for TypeScript.**

Use `SDKThinkingTokensMessage`, which has `type: "system"` and `subtype: "thinking_tokens"` and requires Claude Code v2.1.153 or later. It is emitted while Claude produces a thinking block, including a redacted one. `estimated_tokens` is a running estimate of the thinking tokens generated so far in the current block, and `estimated_tokens_delta` is the increment carried by that one frame. Both numbers are estimates intended for progress display.

```typescript
import { query } from "@anthropic-ai/claude-agent-sdk";

for await (const message of query({ prompt: "Plan the refactor" })) {
  if (message.type === "system" && message.subtype === "thinking_tokens") {
    console.log(`Thinking: about ${message.estimated_tokens} tokens`);
  }
}
```